An empty connector search does not prove that a product has no server, according to the discovery file of the build-connector skill in Anthropic's Small Business plugin. The server may exist somewhere without having been added to the business owner's session. The gap comes from the scope of the search tool: the file states that `ToolSearch` sees only those connectors already configured for the session in which Claude is working.